Where does the code run? Ask that before choosing anything else when a Claude API integration is leaving its legacy workspace key. On your own computer, run by you, the answer points to CLI sign-in. In a workload that has an identity provider, it points to Workload Identity Federation. Anywhere else, it points to a personal key, which acts as you, or a service account key, which acts as a service account.